The integration-management skill, a post-closing M&A tracker in Anthropic's corporate-legal plugin, does not draft consent request letters or novation agreements. It tracks the status of counterparty consents and contract assignments, but the drafting of those two document types is outside its stated scope. According to the skill, they are produced by the written-consent skill or by outside counsel.